**I typed `/mcp` in the Claude Code CLI and there's no `computer-use` server in the list. Where do I start?**

First check that feature-flag fetching is on. After that, go through the requirements for `computer-use`, the built-in MCP server that lets Claude open apps, click, type and see your screen:

- You're on macOS 14 or later.
- Your plan includes computer use: Pro, Max or Ultra, or Team or Enterprise in public beta.
- You're authenticated through claude.ai, not a third-party provider.
- The session is interactive, not started with `-p`.
- On Team or Enterprise, you run Claude Code v2.1.336 or later and an Owner has turned on computer use for your organization.

Each condition that applies to your plan has to be true for the server to be listed.